Forty researched companies, each with a stated reason for being there, get worked, while a scrape of five hundred rows gets ignored. The larger list fails because the owner has no way to see which twenty deserve attention first, and sorting that out costs more effort than the manual process it replaced. This is the argument that Anthropic's lead-finder skill, in the Small Business plugin, gives for aiming at 40 to 60 companies.